**How are these `TryPick` methods meant to be used?**

*Haven't seen this naming before. `item.Result` on a Claude message batch result has `TryPickSucceeded` and friends. Where does the actual data come out?*

It comes out through an `out` variable, with the call itself serving as the `if` condition. In the Anthropic C# SDK:

```csharp
if (item.Result.TryPickSucceeded(out var ok))
{
    var message = ok.Message;
}
else if (item.Result.TryPickErrored(out var failed))
{
    Console.WriteLine(failed.Error.Error.Type.Raw());
}
```

When `TryPickSucceeded` matches, `ok.Message` is Claude's response to that request. When `TryPickErrored` matches, `failed.Error.Error.Type.Raw()` gives the error type, with `Error` written twice in the chain. Here `item` is one result yielded by `client.Messages.Batches.ResultsStreaming(batch.ID)`.